**Setting up sensitivity labels for Claude's Microsoft 365 connector wants another admin sign-in. Does that give it wider access to our files and mail?**

No, that sign-in doesn't read files or email. Connecting a tenant for sensitivity labels is a separate sign-in performed by a Microsoft Entra administrator. It uses four permissions: `openid`, `profile`, `User.Read`, and `SensitivityLabel.Read`. Their purpose is to check the administrator's role and to read the tenant's list of labels. The label checks that the connector carries out on its own need nothing extra either; the permissions already on the connector's permissions list are sufficient for them.